**Q: I've only ever given Claude some tools and let it sort out the job. I assumed agents were a separate, more advanced thing I haven't touched yet. Right?**

You have already used one. Giving Claude tools and letting it figure out how to complete a task is an agent in action.

An agent has two ingredients: a goal and a set of tools. You supply both, and Claude is expected to determine how to accomplish the goal with the tools it was given. You don't script the sequence of steps. That is the contrast with a workflow, which is a series of calls to Claude that follows steps you fixed ahead of time to solve one specific problem.